`jwks_uri`, found in the discovery document for Sign in with Claude (beta), is where an app fetches the keys for verifying an ID token signature manually. The token's header names the signing algorithm in `alg` and the signing key in `kid`. Select the fetched key whose `kid` and `alg` match that header, then verify the signature with a cryptography library for your language. Once the signature passes, check the ID token's claims.